**Describing a record for the first time**

Wei volunteers for an animal shelter and wants Claude to turn lost-pet emails into tidy records. He knows which details matter but has never written a formal description of a data format.

Structured outputs in the Claude API takes a JSON schema, which he sends in the request's `output_config`. Next to `"type": "object"`, the schema has three main parts, shown here in Python:

```python
PET_SCHEMA = {
    "type": "object",
    "properties": {
        "species": {"type": "string"},
        "last_seen": {"type": "string"},
        "has_collar": {"type": "boolean"},
    },
    "required": ["species", "last_seen", "has_collar"],
    "additionalProperties": False,
}
```

`properties` names each field and its type, so `has_collar`, a Boolean, is always `true` or `false`. `required` lists the fields that every reply must include. `additionalProperties` is set to `False` so that Claude doesn't add other fields, and the API requires that setting. With Claude Opus 5, a finished reply follows this schema.